Two situations spare a Google Admin console administrator the client ID search when allowing the Claude Console for Claude Models on Google Cloud (Anthropic managed), though the **Scope** and **Access to Google data** decisions stay as they are for a new app. When a person has already requested access, the administrator opens **Apps pending review**, points to the app, and clicks **Configure access**. When the app already appears under **Configured apps**, the administrator points to it there and clicks **Change access**.